**Short form or explicit control: two comparisons from the Anthropic Ruby SDK**

Listing and uploading each have a brief form that leaves the details to the library and a longer form that hands them to the caller.

**Listing.** Claude API list methods split results into pages. Every list response in the Ruby SDK carries an auto-paginating iterator, so code that wants all items never asks for page two itself:

```ruby
anthropic = Anthropic::Client.new
page = anthropic.messages.batches.list(limit: 20)
page.auto_paging_each { |batch| puts(batch.id) }
```

A single item from the page in hand is available as `page.data[0]`. Code that acts at page boundaries, such as printing progress, uses `#next_page?` and `#next_page`:

```ruby
page = anthropic.messages.batches.list(limit: 20)
loop do
  page.data&.each { |batch| puts(batch.id) }
  puts("page done")
  break unless page.next_page?
  page = page.next_page
end
```

**Uploading.** The `file:` parameter of `anthropic.files.upload` takes raw contents, a `StringIO`, or a `Pathname` directly. `Anthropic::FilePart` is the explicit wrapper.

| Need | Value for `file:` |
|---|---|
| Send contents already read | `File.read("/path/to/file")` or a `StringIO` |
| Send the file name, avoid paging a large file into memory, or both | `Pathname("/path/to/file")`, after `require "pathname"` |
| Set the file name, the content type, or both | An `Anthropic::FilePart` |

```ruby
file = Anthropic::FilePart.new(File.read("/path/to/file"), filename: "/path/to/file", content_type: "...")
puts(anthropic.files.upload(file: file).id)
```

Whichever value is passed, the returned file metadata exposes the `id` that the last line prints.